When discussion material and operational notes land in the same document, each one hides the other. End-of-sprint writing contains both kinds: one part is meant to start a team conversation, and another part tells the incoming on-call engineer what to watch. The prompting practice that follows for Claude Cowork is to split outputs that serve different purposes, which here means asking for the sprint retro as one document and the on-call handoff as another.